Priya starts coding tasks at her desk in the morning, checks in from her phone on the train, and wants a nightly job to run on the same project. She assumes each of these needs its own copy of her settings.

It doesn't. Claude Code cloud environments, the configurations that cloud sessions run in, are the same wherever a cloud session begins. The list covers the Desktop app, the Claude mobile app, the browser at claude.ai/code, the terminal with `claude --cloud`, cloud scheduled tasks, and Claude Tag. An environment Priya configures once is therefore usable from her desk, her phone, and her scheduled nightly job. Should her company run a self-hosted environment, each of those six surfaces can route to it as well.